**I copied a Claude model ID from an old blog post. How do I check that it's current?**

*I'd also like to confirm the context window, meaning how much text the model can take in, before I commit to it.*

Check it against the Claude Models Overview page, which covers all Claude models:

```
https://platform.claude.com/docs/en/about-claude/models/overview.md
```

That one page gives the current model IDs and context windows, so it answers both of your questions. It also shows pricing and comparative latency, which helps if the ID from the blog post isn't what you want and you need to pick another model. Because the URL ends in `.md`, it returns Markdown that `curl` or a web fetch tool can read.